**Q: I already paste functions into Claude.ai, copy the fixed version, and drop it back into my editor. It works, though it gets tedious. Would Claude Code change anything for me?**

It removes that round trip. Unlike Claude.ai, Claude Code has direct access to your files, your terminal, and your entire codebase. You don't have to carry code into a chat and carry the answer back out, because Claude Code goes into the project and does the work itself. For your workflow, that means you describe the fix you want, and Claude Code can read the function where it lives and edit the file directly.